**My understanding is that read-only mode makes it impossible for anyone to disconnect our Slack workspace from Claude Tag. Correct?**

Only partly. While Claude Tag read-only mode is on, disconnecting a Slack workspace or an Enterprise Grid in claude.ai is refused, even for an organization owner. The Slack side remains open: uninstalling Claude's Slack app is an allowed change.

An uninstall matters because it can disconnect a workspace and delete the workspace's data. The mode blocks the disconnect action in claude.ai, but it does not protect a workspace against the app being removed in Slack. These rules apply to the Claude Tag API, which is in beta and available to Claude Enterprise organizations only.